**Continue requests on a message thread can't send `tools`**

A continue request on a message thread in the Claude Messages API can't send `tools`. This matters for async tool fixes. To declare the wait tool for a conversation that lacks it, replay the conversation in a new create request that declares it. To turn async calls into ordinary calls with one final result each, edit your own copy of the conversation and replay that copy in a new create request.